Five steps take a product metrics review from raw data to next moves. Data is collected first, then arranged, then examined for trends. Only after that is the review itself written, and a follow-up with the user closes the sequence. This order (gather, organize, analyze, generate, follow up) is the workflow of metrics-review, a skill in the Product Management plugin of Anthropic's anthropics/knowledge-work-plugins repository.